**Fire-and-forget video jobs with QuickDesign**

Starting a video job and collecting it minutes later, from another terminal or even a cron tick, works in the QuickDesign CLI because a generate command without `--wait` returns immediately with a request id. Piping the output through `jq -r '.request_id'` extracts that id. The later step polls QuickDesign's backend (the BFF) again, fetches the file once it is done, and outputs JSON in the shape that `--wait` produces. That step is the `wait` command:

```bash
quickdesign video wait seedance "$JOB" --timeout 1800000 -o ./out.mp4
```